The help desk at a board game publisher needs a canned reply for designers who report that a rules-checking folder they uploaded to claude.ai won't run. The publisher is a Claude Enterprise organization with **Plugin security scanning** on, so each newly uploaded or edited custom Agent Skill is usable or not according to its scan:

| Scan status | What the designer gets |
| --- | --- |
| Not yet completed | Blocked from use |
| Failed | Blocked from use |
| Passed with a warning | Usable, behind a caution notice |

A block therefore doesn't always mean a failure, since the scan may still be unfinished. When the Skill did fail, the reply should route the designer to an organization owner or to a member whose custom role can manage **Libraries**. Those people can allow some failed Skills, which is no promise for any particular one.